**Q: Excel Demo for the Claude Agent SDK: new files only, or existing data too?**

Both. Generating new workbooks is only part of what the Excel Demo does. Anthropic's Electron desktop application, powered by Claude and the Claude Agent SDK, also demonstrates how to analyze and manipulate spreadsheet data that already exists. Data analysis is one of its features: it analyzes existing spreadsheets and extracts insights from them.

If you already have a workbook and want to explore how a Claude-powered agent can examine or rework its data, this demo is a relevant example. Keep that exploration on your development machine, because the Excel Demo is intended for local development only and should not be deployed to production or used at scale.